**Q: Hi all! I keep looking for somewhere to list my skills in a Claude request from C#. Which object actually holds them?**

The `Skills` list sits on a `ContainerParams` object. In the Claude API C# SDK, each Agent Skill you attach is a `SkillParams` entry in that list:

```csharp
new ContainerParams
{
    Skills = [new SkillParams { ... }]
}
```

Use that container together with the code execution tool class `CodeExecutionTool20260521`, which is the dated version paired with Agent Skills. You don't need the beta client for this: Agent Skills is non-beta, so send the request through `client.Messages.*` with the `MessageCreateParams` from `Anthropic.Models.Messages`.